`role: "system"` messages are the one exception to sending identical `messages` to every Claude model in a route. For a model that does not accept them, Claude Sonnet 5 for example, leave them out of that model's requests only. Instructions and tools still in force go in that model's top-level `system` and `tools`. The stored history keeps the messages, and the full history is sent again to the Claude API once the conversation is on a model that accepts them.